**Finding where the transfer begins**

Lucia manages a restaurant and uses Claude on the web for rotas and supplier emails. She has heard that Claude can take in what her previous AI assistant learned about her, but she cannot find the starting point and has lost the wording she was supposed to send to the old service.

The memory import flow solves both problems. In Claude's new memory experience, Lucia goes to **Settings > Your Claude**, or **Settings > Memory** in the older Settings layout, and selects "Start import." The flow displays the recommended export prompt, which she sends to her previous service, along with a text box where she pastes the results.

Imports are experimental and are available on the web and in Claude Desktop on the Free, Pro, Max, Ultra, Team and Enterprise plans.